Following a sample line by line, an intern at a solar-panel installer tries to let the site-survey agent keep chatting while a roof-measurement tool runs. The `async_tools` field for Claude Managed Agents sessions is nowhere to be found in the project's Python SDK or in the `ant` CLI on her laptop.

Both are out of date. Older SDK and `ant` CLI versions don't have the field, so she needs the latest version of whichever one creates the session. After upgrading, this call turns on async tools, letting the agent work while calls run:

```python
session = client.beta.sessions.create(
    agent=AGENT_ID,
    environment_id=ENVIRONMENT_ID,
    async_tools={"type": "enabled"},
)
```

The code that answers the calls matters too. If `EnvironmentWorker` or the session tool runner serves the roof-measurement calls, it has to be updated before any session uses async tools.